A new custom instruction in Claude Tag (standing guidance for Claude in Slack) applies to sessions started after it is saved. Every new thread reads it right away. A thread that is already running keeps the old text. At the channel's top level, Claude picks up the new text on the next channel message, when it replaces the channel's session. To confirm what a session is reading, start a new thread and ask Claude to repeat its admin instructions.